Aisha, a marketing analyst, finished a Claude Academy course on a weekend. On Monday her manager says it isn't counted for the company, and Aisha notices a small label on the course that reads "Personal".

The label reflects which account she used. Claude Academy marks a course "Personal" when two conditions hold: the learner took it while signed in with a personal Claude account, and the learner is also a member of a Team or Enterprise organization. Aisha signed in at home with her own account, and her employer has a Claude Team plan, so both apply.

Personal courses don't count toward the organization, which explains what her manager sees. A banner on her Your learning page offers to move such courses to the organization.